**Troubleshooting a custom parser for Claude Messages API streams**

These entries apply to code that reads the server-sent events of a streamed Message directly.

**A content block starts and stops with no delta in between.** This is valid. A block consists of `content_block_start`, any number of `content_block_delta` events, and `content_block_stop`, and that number can be zero. Blocks that arrive whole include server tool results such as `web_search_tool_result`, `redacted_thinking` blocks (unless the request asks for token estimates), and the `fallback` block that appears at each model boundary of a server-side fallback. Remove any check that demands at least one delta.

**Content ends up in the wrong position.** Use the block's `index` to place it. That value matches the block's position in the final Message `content` array.

**Reported token usage is too high.** Check whether the parser sums the `usage` values across `message_delta` events. A stream can have more than one such event, and the token counts in them are cumulative. Replace the stored count when a new event arrives instead of adding to it.

**Tool input fails to parse, or a thinking signature never comes.** If the request enabled Resumable Messages, a beta feature, inspect the `content_block_stop` event for `incomplete: true`. A block marked that way is excluded from the final `content`. The parser should skip its tool input and should not wait for its thinking signature.